# Freeing up context during a long Claude Code task

Context can fill up before Claude Code finishes a job, and the choice of remedy depends on whether the earlier discussion still matters. To continue with a summary of what came before and regain room, use `/compact`. To begin again without the old conversation, use `/clear`, which leaves your settings and your CLAUDE.md project instructions in place. Long work goes best when divided into phases, each one separated from the next by a `/clear`.